Inside `agent_toolset_20260401`, Claude Managed Agents offers eight built-in tools. `bash` executes shell commands. `read`, `write` and `edit` read a file, write a file and replace a string in a file. `glob` matches files by glob pattern, and `grep` searches text by regex pattern. `web_fetch` retrieves content from a URL, and `web_search` searches the web for information.